Jun got a Claude Code mod's pictures working inside tmux on Monday. After his tmux server restarted, the pictures were back to dimmed captions, and he couldn't remember the steps.

A mod's `Image` element needs two tmux options to draw there, alongside other requirements such as Claude Code v2.1.310 or later and tmux 3.3 or later. For each option that isn't already set as required, Jun runs its command in his shell:

```bash
tmux set -g allow-passthrough on
tmux set -g focus-events on
```

Next he detaches from tmux, attaches again, and restarts Claude Code. Another restart of Claude Code is needed whenever he attaches tmux from a different terminal, for example when moving from kitty to Ghostty.

To keep both options across tmux server restarts, which is what he missed the first time, he adds both lines to `~/.tmux.conf`.